**Printing only the reply text from `ant messages create`**

*I want just Claude's answer on stdout from the `ant` CLI. I figured I'd grab the first content block, since that's always the text, right?*

Not always: the first block in `content` can be a thinking block. Select the block by its type. The `--transform` flag takes a GJSON path, a query syntax for extracting fields from JSON, and `-r` (`--raw-output`) prints strings without quotes:

```sh
ant messages create --model claude-opus-5-6 --max-tokens 1024 \
  --message '{role: user, content: [{type: text, text: "Say hello."}]}' \
  --transform 'content.#(type=="text").text' -r
```

The path finds the block whose `type` is `text` and prints its `text` field. No `jq` is needed.